**Cowork in the cloud** is the setting that Team and Enterprise plans need for Claude Cowork to work on the web and on mobile. Cowork is the feature in which Claude completes a multi-step task from a description of the outcome. The setting is off by default on Enterprise plans. When it is off for a user with the legacy setup, where **Chat** and **Cowork** are separate options, the message box on web and mobile does not show the Cowork option.